SEO, security headers, broken links and performance are the four subjects of the standard technical audit in one Claude marketplace plugin. Next to that audit, the same plugin examines a site's presence in AI assistants, both checking and monitoring how it appears in ChatGPT, Perplexity, Claude and Gemini. This combination is what the listing for Website Auditor describes.